**Catching conflicts between parts of a document**

A report may state a wind load spec in one section that clashes with the material spec given somewhere else. An agent that spots problems one by one differs from an agent that reasons across sections and links them, and the second kind can find such a conflict. In a compliance review app built on Claude Opus 5, the setting that enables this on the auto-review call is adaptive thinking, where Claude chooses when and how much to reason before responding.